**I'm new to the TestDino plugin and I have no idea what my project's ID is. If I ask Claude to look at my manual runs, is it stuck until I dig that up?**

No. The testdino-manual-runs skill, which guides Claude through manual test runs in TestDino, handles that case in its first step: Claude calls the TestDino `health` tool if the `projectId` is not known. According to the TestDino plugin's README, a `health` call returns your identity, the connector scope and the `projectId` values you can use in follow-up prompts.

The step is conditional. When the `projectId` is already known, the skill's flow has no need for `health` and moves on to discovering runs with `list_manual_runs`.